To look for nearby part-time or hourly work in a chat with Claude, a job seeker needs a way to search and a way to narrow what comes back. The Snagajob plugin covers both. It accepts job title, location or industry as the basis of a search, offers location, industry and job type as filters, and lets the person browse postings from actively hiring employers.